**Q: We keep one of our lists by hand in a spreadsheet, and I know it has stray spaces and random capitals. How does the join cope with that?**

The data-consolidate skill in Anthropic's Claude for Manufacturing plugin has a class for this. Class 5, case and whitespace, covers trailing spaces and inconsistent capitalization, which usually come from a manual export or a hand-maintained sheet. The skill tries a normalization ladder on keys that fail to join, which is an ordered series of clean-up steps called rungs. A mismatch falls into Class 5 when rungs 1–2 produce a match. The proposed fix is to trim the whitespace and case-fold the keys for comparison. As with the other seven classes, these rows are reported separately, with counts and example rows.